Claude for Manufacturing, Anthropic's plugin for manufacturers, supports estimators who are quoting a new job. An estimator can ask Claude to read a customer's request, list what's missing, compare costs on similar jobs and draft the quote for release. Through the plugin's Oracle NetSuite connector, Claude pulls actual orders, inventory, production steps and job costs when it drafts the quote.